**My dev server picks a different port every launch. Do I register each one with Claude Platform OAuth?**

No. Register a local-development URI with an asterisk where the port goes, and it matches any port:

```text
http://localhost:*/callback
```

That is the only flexible match in Claude Platform OAuth, which is in beta. Everywhere else, the `redirect_uri` in your authorization request (the address the browser returns to after approval) has to be identical to a URI registered on your app. Wildcards don't work, and neither does prefix matching, so registering `https://app.example.com/oauth` doesn't cover `https://app.example.com/oauth/callback`. An app can hold at most 10 registered redirect URIs, so the asterisk port also saves you slots for your deployed environments.